# Reference: the files ci-review leaves for the job

The ci-review skill of the Claude Security plugin runs in the plugin's GitHub Action and writes its output to a report directory at the absolute path `<reports>/CLAUDE-SECURITY-<ts>`. Here `<reports>` is the folder named in the probe file `.git/claude-security-probe.json`, not the start folder the plugin's recipes would use. People see the report's prose in the review or on the job summary, so it names files from the repository root and contains no absolute machine path.

`CLAUDE-SECURITY-RESULTS.jsonl` holds the new findings, one per line.

`CLAUDE-SECURITY-PREVIOUS.json` records what happened to findings reported earlier. For each entry in the probe's `previous_findings` with no new finding of the same `claudeSecurityPluginFindingId` and `line`, Claude reads the file at that path and line with the Read tool, not a shell command. The result is a JSON array with one object per entry read:

```
{"claudeSecurityPluginFindingId": "<id>", "line": <the entry's line>, "status": "fixed" | "not_reassessed", "note": "<one sentence>"}
```

A status of `fixed` requires that the code was read and the flaw is gone. When Claude cannot tell, or the flaw remains, the status is `not_reassessed` and the note says which. No file is written when `previous_findings` is empty or absent, or when every entry matches.

`CLAUDE-SECURITY-COMPLETE`, holding `complete`, marks a rendered report as finished.

`explanations/<id>.json` comes from `claude-security:finding-explainer` agents, one per finding that lacks `older_than_the_change`, sent at most eight per message; the step is skipped when any finding holds CWE-798, CWE-259, CWE-321 or CWE-671. Claude retries none, and where an explanation is missing the review shows the scan's own text.